If a Claude API application rewrites its top-level `system` parameter in the middle of a conversation, all previously cached turns get processed again without the cache. Prompt caching matches on the prefix, and `system` comes before the whole history, so an edit there invalidates what follows. A new instruction placed after the history avoids that loss. On models that allow it, such as Claude Opus 5.5, this is done with a mid-conversation system message: a `role: "system"` entry added to `messages[]`.